S&P Global - Adaptive Retrieval, a plugin in the Claude marketplace, can be used alongside S&P Global - Deterministic Retrieval. Its listing suggests the pairing for teams that need both structured and flexible data access. Adaptive Retrieval itself is presented as offering flexible data access for complex workflows where the data path isn't predefined.